After a merger, a holding company tidied up the Claude organizations under its parent organization. Weeks later the IT director finds that a regional team's organization is gone and wants to trace whether someone asked for its removal or it went out in a batch.

Two activity types in the Compliance API activity feed cover this. `org_deletion_requested` records that deletion of the organization was requested. `org_deleted_via_bulk` records that the organization was deleted through a bulk operation. Both can be pulled in a single call:

```
GET /v1/compliance/activities?activity_types[]=org_deletion_requested&activity_types[]=org_deleted_via_bulk
```

The endpoint lists activities for the authenticated tenant, which is the caller's parent organization, or the organization itself when it has no parent. Each record includes an `actor`, and the optional `organization_id`, `organization_uuid` and `created_at` fields help him match it to the missing organization.